The cash line of a business pulse report reads "not available from MYOB" for MYOB users because, according to the business-pulse skill in Anthropic's Small Business plugin, MYOB holds no cash balance. Other ledger figures are still reported. What customers owe, including overdue amounts, is fetched with `myob_get_outstanding_customer_balances`. Revenue for the month so far and the P&L (profit and loss) trend take two steps: `myob_get_financial_year_dates` to establish the financial year, followed by `myob_get_profit_loss`.